Your code lives at `https://github.com/owner/repo` and an agent is supposed to review it. With Claude Managed Agents (beta header `managed-agents-2026-04-01`), the repo is declared in the HTTP request that starts the session, `POST /v1/sessions`. Put the address in `url`, a location such as `/workspace/repo` in `mount_path`, a token such as `ghp_...` in `authorization_token`, and the branch in `checkout`, for example `{"type": "branch", "name": "feature-branch"}`. Together they make one item of the `resources` array, marked `"type": "github_repository"`.